**Q: I keep getting a 404 from `/v1/organizations/connector_requests`. I've checked the URL three times, and we're on Claude Enterprise. Did the endpoint get removed?**

Look at your headers first. List Connector Requests is part of the Connectors API, which is in beta, and every request must include this header:

```
anthropic-beta: ce-connectors-2026-09-16
```

A request without it returns `404`, exactly as if the endpoint did not exist, so the response gives no hint that a header is the cause. Add it to each call, including the calls that fetch later pages.

If the header is present and the 404 persists, check `organization_id`, since passing an organization your key can't read also returns 404. The API is also unavailable to organizations with HIPAA readiness enabled.